Researchers at a computing center log in to their cluster from a terminal with Kerberos tickets and SSH certificates, using carefully tuned `ssh_config` files. Their administrator, Owen, wants remote Code sessions in Claude Desktop on 3P to work the same way.

He sets the `sshTransport` key to `system-openssh`. Code then connects with the device's OpenSSH client, so that client's own Kerberos, certificate and `ssh_config` support applies. The `sshClientPath` key determines which program runs; unset, it is the first `ssh` on the user's PATH.

The program must be OpenSSH 7.6 or newer, and on Windows normally Win32-OpenSSH 9.4 or newer. One fallback remains: if `sshClientPath` is unset and a Windows device has no usable client, the app uses its built-in SSH library instead. Owen therefore checks the Windows machines for a recent enough client.